**Where exactly can `{"type": "auto"}` go in a Claude Managed Agents config? I assumed it was only for Anthropic's built-in tools.**

It goes anywhere a `permission_policy` is accepted. That means a toolset's `default_config`, which applies to all of its tools, an individual `configs` entry for one tool, or a custom tool. Both toolset kinds support it: `agent_toolset_20260401` for the built-in tools and `mcp_toolset` for connected MCP servers. This `configs` entry has the server evaluate each call to `edit`:

```json
{ "name": "edit", "permission_policy": { "type": "auto" } }
```

Neither toolset kind defaults to `auto`, so set it explicitly. Take care with an `mcp_toolset`, whose default is `always_ask`: switching it to `auto` lets calls to a third-party service run with no one reviewing them.